Anthropic's ticket-triage skill, found in the customer-support plugin of the knowledge-work-plugins repository, gives Claude three phrasing patterns for choosing a support ticket's category. "It used to work and now it doesn't" means Bug. "I want it to work differently" means Feature request. "How do I make it work?" means How-to. For unclear cases the skill says to lean toward Bug, on the reasoning that investigating a report is better than dismissing it.